**Decision guide: which Harness Loop skill fits the moment**

The Harness Loop plugin by Thinh Le, listed in the Claude marketplace, supplies five stage skills for AI coding agents. In order they are harness-ui-design, harness-tech-design, harness-write, harness-review and harness-verify, numbered stage 1 to stage 5. The questions below match a situation to a skill.

**Is a user-facing interface about to be built or changed?** Choose harness-ui-design. New screens, visual changes and a project's first design system all qualify. It fixes things such as tokens, type scale and layout. This first stage is conditional on there being interface work of that kind.

**Will the change add or alter an interface, a data shape, stored state or a dependency, or behaviour across more than one area?** Choose harness-tech-design, the stage 2 skill, and do so before implementing.

**Is the technical design settled and ready to build?** Stage 3, harness-write, is the skill for implementation.

**Is implementation done but verification still ahead?** That gap belongs to harness-review. At stage 4 the change set is read for correctness, contract fidelity, duplication and convention drift, and the findings are reported and triaged.

**Has review finished, or has a slice of the work just landed?** Either case calls for harness-verify. The stage 5 skill cross-reads every seam from both of its sides, runs the project's own checks and ends in a single verdict.